**How can effort change while the cache still matches?**

Prompt caching on the Claude API relies on the prefix of a request matching what was cached. An effort change can leave that prefix alone if it is expressed as an addition instead of an edit. The developer keeps every earlier message as sent, keeps the top-level effort setting as it was, and adds one `role: "system"` message holding the new level in `output_config.effort`. Since the change comes after the existing content, the prefix is intact. This technique is per-message effort, in beta on select models.